**What a gateway passes on and what it answers itself**

An integration team runs a gateway that accepts webhook POSTs from MCP servers and puts events on a queue for agents. Its filter drops anything that isn't an event, and the agents never hear that a subscription ended or that events were skipped.

Under the MCP Events extension (SEP-3415, 2026-10-05), that filter breaks a requirement. Bodies with a top-level `type` are control envelopes, and they are handled in two ways:

- `gap` (events were skipped) and `terminated` (the subscription ended) MUST be forwarded to the consuming client by the same channel used for events, which here is the queue.
- `verification` (the server's check that the endpoint wants deliveries) is not forwarded. The gateway consumes it and answers in the HTTP response.

The client still finds out whether verification passed, because the outcome comes back in its `events/subscribe` result.